The Duvo plugin in the Claude marketplace lets a user with a connected Duvo workspace pull up Pulse dashboards. Its tool list includes two entries that carry the Pulse dashboard name: `answerPulseDashboardQuestion`, which is named for answering a dashboard question, and `attachPulseDashboardConnection`, which is named for attaching a connection.